**Decoded a signature line on an Access Transparency checkpoint, and the first four bytes are `1dff5fe4`. Which key is that?**

That value is the key hash of Anthropic's current ECDSA signing key for the Access Transparency transparency log, which is in beta. A checkpoint is the signed statement that commits to all log entries, and the first 4 bytes of a decoded signature line select the key to verify with. The details of this key are:

- Key hash: `1dff5fe4`
- SHA-256 fingerprint: `1dff5fe420d49743fe444a04fc17f818eea856699dec2ebbc24df15602c74a58`
- Algorithm: `ecdsa_p256_sha256`
- Signing since: 2026-08-17

The key hash is only a selector, the first 4 bytes of the fingerprint, and it is not an identity. To confirm that you hold the right key, compare the full 64-digit fingerprint.